To keep a chart from landing on a slide as a small thumbnail, or from dragging its underlying data along with it, two habits apply. Select just the chart object before copying so no source data comes with it, and once it is pasted on its own, resize it until it fills the area the template set aside. Anthropic gives Claude this guidance in the pitch-deck skill, the part of the financial-services repository's Pitch Agent plugin that populates investment banking pitch deck templates.